**Q: I thought Claude Code always swaps models when Agent Platform says one is unavailable. Mine just failed. Why?**

Switching has exceptions. On Google Cloud's Agent Platform (formerly Vertex AI), when you haven't configured a fallback model chain, a rejected Claude Code request fails in cases such as these:

- The session is on a pinned model.
- The session is still on the specific Sonnet or Opus version you started it on, such as with `--model`.
- In this session, you last set `/model` to a specific non-default Sonnet or Opus version, such as Opus 4.8.
- None of the models Claude Code tries is available.

Auto mode narrows the candidates: there, Claude Code only switches to a model that auto mode supports on Agent Platform.